**Efficient mode in unified Claude**

Efficient mode is a Claude Enterprise control that keeps the unified Claude experience (Chat and Cowork merged into one) on Sonnet and Haiku models. With it on, new sessions start on Claude Sonnet 5.5 at low effort. Admins turn it on for the whole organization on the Models page, or for specific custom roles. Other products aren't affected by it. Separately, the organization's model allowlist also applies to unified Claude.